Long summaries need space once an application runs on Claude Opus 5.6, so allow for them when you migrate Messages API code. Every starting model is covered, from Claude Opus 4.1 through Claude Opus 5.5, along with Claude Sonnet 5, 5.5, and 5.6. The condition that triggers this step is the use of compaction.